# Onboarding note for a life sciences lab using Claude Science

To new lab members: Claude Science is the group of research plugins and interactive viewers that we use in Claude chats. This note describes our habits with it.

We add both plugin sets. **Claude Science: Life sciences** covers genetics, proteins, drug research, and other life sciences fields, and it connects Claude to PubMed, bioRxiv, ChEMBL, Clinical Trials, and further research databases. It works only together with **Claude Science: Research and analysis**.

If you have no data yet, practice on an example session. Open one at claude.ai/science, go to its end, and send a message to carry it on in a chat of your own.

With real data, begin a new chat and attach the file. For an entire folder, use the Claude desktop app, where **+** in the message box offers **Add folder**. Then either choose **Science** from the **+** menu or mention Claude Science by name, as in "Use Claude Science to test whether the treated and control groups in this file differ."

Claude may pause to ask before it runs code. Read what it proposes, and approve it once you have checked it. The message box has a permission setting, and moving it from **Manual** to **Auto** reduces how often Claude asks.

Figures, tables, and other files come back in the chat. To question or change something in a figure or table, open it, click the part concerned, and leave Claude a comment.